`cold-start-interview` is a skill in Product Legal, a Claude marketplace plugin. It connects to the user's launch tracker, reads past reviews and learns the user's risk calibration, which is what the plugin later reviews product launches against. The plugin's listing says to use the skill on a fresh install or when onboarding product counsel.